**Briefing: streaming, recording and handlers in the Zoom Video SDK for Linux**

*Where the class list lives.* The anthropics/knowledge-work-plugins repository on GitHub holds the partner-built Zoom plugin for Claude. Inside the plugin's video-sdk skill is a Zoom Video SDK Linux API reference, organized by class category, that cites https://marketplacefront.zoom.us/sdk/custom/linux/.

*Streaming.* Streaming classes fall into two categories. RTMP live streaming is provided by `IZoomVideoSDKLiveStreamHelper`, which is grouped with the general helpers. The streaming category holds five others. `IZoomVideoSDKIncomingLiveStreamHelper` covers an incoming live stream. Broadcast has a controller, `IZoomVideoSDKBroadcastStreamingController`, and a viewer, `IZoomVideoSDKBroadcastStreamingViewer`, along with `IZoomVideoSDKBroadcastStreamingAudioCallback` for audio and `IZoomVideoSDKBroadcastStreamingVideoCallback` for video.

*Recording.* Cloud recording is the job of `IZoomVideoSDKRecordingHelper`. Recording consent is separate and belongs to a handler, `IZoomVideoSDKRecordingConsentHandler`.

*Other in-session features.* Audio controls come from `IZoomVideoSDKAudioHelper`, video and camera controls from `IZoomVideoSDKVideoHelper`, and screen sharing from `IZoomVideoSDKShareHelper`. Chat messaging uses `IZoomVideoSDKChatHelper`, live transcription uses `IZoomVideoSDKLiveTranscriptionHelper`, and phone dial-out uses `IZoomVideoSDKPhoneHelper`.

*Remaining handlers.* Five more classes share the handlers category with recording consent. `IZoomVideoSDKPasswordHandler` is the password handler. Camera control is split between `IZoomVideoSDKCameraControlRequestHandler` for requests and `IZoomVideoSDKRemoteCameraControlHelper` for remote camera control. `IZoomVideoSDKProxySettingHandler` covers proxy settings, and `IZoomVideoSDKSSLCertificateInfo` represents SSL certificate info.